project-artifact is a plugin kept in Anthropic's `claude-plugins-official` GitHub repository, in the folder `plugins/project-artifact`. It generates a living status page for a project and publishes that page. The plugin is meant for work too big to cover in one update: a migration, a launch, a research effort, or any other project made of several workstreams that are tracked over time.